Which Google tokens should be allowed to become Claude API access tokens? For a Google Cloud workload the answer names an intended audience, `https://api.anthropic.com`, plus two facts about the Google service account: its numeric ID and its email. In a Workload Identity Federation rule, the audience sits at the top level and the two account values nest under `claims`, all inside the rule's `match` block:

```json
"match": {
  "audience": "https://api.anthropic.com",
  "claims": {
    "sub": "104892101234567890123",
    "email": "inference-worker@my-project.iam.gserviceaccount.com"
  }
}
```